What should a recruiting platform's resume-screening worker do after the agent's turn fails partway through a large job? Its current code gives up at once and asks a human to restart everything.

In Claude Managed Agents (beta), that failure appears as `session.status_idle` with the stop reason `retries_exhausted`. The next step depends on what the session does afterwards.

If a workflow run (a background execution of the agent's multi-agent program) has ended and the agent hasn't yet read its result, the server starts a new turn with no input from the client. The session returns to `running`, and the worker only has to wait for the next idle.

If the session stays idle, the worker should read the `session.error` event that preceded the idle and get the cause fixed. Two routes remain after that: send a `user.message`, or read each run's `result` directly.